**Q: First week with the Claude API. Which effort level should I pick for Claude Opus 5.6? A sample project I copied was written for Claude Opus 5.5.**

Begin with `medium`, which is the default on both Claude Opus 5.6 and Claude Opus 5.5. The two models offer the same five effort levels, so the level in your sample project is valid on Claude Opus 5.6.

A shared name doesn't mean shared behavior, though. A given level doesn't produce the same amount of thinking on each model, so a choice that suited the sample on Claude Opus 5.5 may not suit your work on Claude Opus 5.6. Run several levels on your own tasks and compare the results before you settle on one.